A release checklist at a car-wash franchise asks for the maturity and the providing API of each dependency. Goran's shift-handover agent, which keeps notes on faulty equipment from day to day, uses `claude-haiku-5-5` at some sites and `claude-opus-5-6` at others, so he expects to write two entries.

One entry covers both. The notes sit in memory stores, which let an agent carry information past the end of a session. Memory stores are in beta on every model, so neither `claude-haiku-5-5` nor `claude-opus-5-6` changes the status. They are provided through the Managed Agents API on each supported platform: the Claude API, Amazon Bedrock, Claude Platform on AWS, and Claude Models on Google Cloud (Anthropic managed).

Goran records "beta, Managed Agents API" and adds the beta header for his platform, which on the Claude API is `agent-memory-2026-07-22` for memory store calls.